# Briefing: Claude's Microsoft 365 integration, October 16, 2025

**The announcement.** On October 16, 2025, Anthropic published "Claude and your productivity platforms," which announced two additions to Claude: an integration with Microsoft 365, and enterprise search, a way to search across the tools that an organization has connected to Claude.

**The connector.** The link to Microsoft 365 is an MCP connector. It opens three kinds of material to Claude: a user's documents, their communications and their calendar. Four Microsoft products work with it:

- SharePoint
- OneDrive
- Outlook
- Teams

**The purpose, according to Anthropic.** Anthropic's argument is about context. With access to documents, communications and calendar, the company says, Claude can collaborate more effectively. It names three results for users: help reasoning through complex problems, making informed decisions and taking action faster. Anthropic also describes the aim as spending less time gathering information and more time on decisions and work.

**Availability.** On the day of the announcement, all customers on the Claude Team plan and the Claude Enterprise plan could get the Microsoft 365 connector. Access comes in two stages, and the order is fixed. An administrator first enables the connector for the organization. Only after that can individual users authenticate with their own accounts. An employee at a Team or Enterprise organization therefore cannot begin using the connector until an administrator has turned it on.